**Listing eligibility for sign-up with Claude**

Listing eligibility determines whether a connector can offer sign-up with Claude (beta). The listing has to meet every one of these conditions:

- It describes a remote connector.
- It is Verified; a Community listing is excluded.
- It is published.
- It has one server address.
- Its **Authentication requirement** is set to **Always required**.

Missing any single item leaves the connector unqualified for sign-up through **Continue with Claude**.